A code-audit product hands each part of a repository to a subagent, a helper that works in its own thread. It also starts workflow runs, consults an advisor and runs an outcome evaluation. The developer wants slow scans not to block the agents and asks whether each thread needs its own setting.

In Claude Managed Agents, one session field handles it. Async tools let an agent keep working while tool calls run, and creating the session with `async_tools={"type": "enabled"}` covers:

- the primary thread
- subagents
- the threads of workflow runs

Calls from these threads that wait on the client reach the session stream as they come, so the audit client should be ready to answer a subagent's scan request whenever its event arrives.

Two kinds of thread are outside the setting: an advisor's thread and an outcome evaluation's thread.